**We have a pile of spend with no cost code. How do I see which people it belongs to?**

Change two things in the Usage and Cost Analytics API cost request that normally groups by `tags.claude_apps[cost_code]`. First, group by `actor` instead of the tag. Second, add a `claude_apps` filter whose value is empty, which selects usage that has no value for the tag. In a URL, the filter is written:

```
tags[claude_apps][cost_code][]=
```

Nothing follows the equals sign. Substitute your tag key for `cost_code` and keep `claude_apps` unchanged. The result shows who has usage with no tag value. This belongs to reporting with chat and session tags, in beta for eligible Claude Enterprise organizations.